During review, someone on a tide-forecasting team asks an awkward question: if the agent's pods can reach the whole internet, can they also reach the cluster's control address, which is public?

They could, unless it is listed. Self-hosted Claude Managed Agents has `egress.clusterCIDRs` in `cma-values.yaml` for cluster addresses that internet-connected sandbox pods must not reach. On GKE, print the API endpoint using your cluster's name:

```bash
gcloud container clusters describe my-cluster --format 'value(endpoint)'
```

Then put that address in place of the example one:

```yaml
egress:
  mode: publicInternet
  clusterCIDRs:
    - 203.0.113.10/32
```

The sandboxes Helm chart blocks four private ranges by itself: `10.0.0.0/8`, `172.16.0.0/12`, `192.168.0.0/16` and `100.64.0.0/10`. A pod, service or node range inside those needs no entry, while one outside them belongs in the list. `publicInternet` still lets sandbox code send any readable data to the public internet.